The on-call dashboard for a subtitle-translation service counts every dropped piece of Claude's reasoning as "history was modified". After a router began moving conversations between `claude-opus-5-5` and `claude-opus-5`, engineers hunted for an edit that did not exist.

Preserved thinking runs two checks on a replayed `thinking` block. The model check asks whether the current model reads blocks from the model that produced it. A change of `model` triggers it, and it is reported as `model_binding_mismatch`. The prefix check asks whether the earlier conversation is unchanged and does not compare `model`.

The dashboard should give `model_binding_mismatch` its own counter and attribute it to routing. As observed on the Claude API on 2026-09-03, a model switch did not fail the request in `"error"` or `"drop_block"` mode: the model check has no error setting, so an unreadable block is dropped rather than rejected.